When Zoom answers a user-creation request with HTTP 409, one example in the Zoom plugin for Claude (anthropics/knowledge-work-plugins) reports that the user already exists; an HTTP 400 is reported as invalid user data. The same example falls back to a Basic account when no type is given and does not require a password:

```javascript
type: userInfo.type || 1,  // 1=Basic, 2=Licensed
password: userInfo.password  // Optional
```

These choices belong to the axios-based function that sends `action: 'create'`, named `createUser`.